One matter's files stay off limits while Claude works on another unless `Cross-matter context` is `on`. For the active matter, Claude is to load `matter.md` and save outputs in `~/.claude/plugins/config/claude-for-legal/ai-governance-legal/matters/<matter-slug>/`. If workspaces are enabled without an active matter, the user is prompted to run `/ai-governance-legal:matter-workspace switch <slug>` or answer `practice-level`. In-house users have workspaces disabled by default, in which case practice-level context applies. The setting is read from `## Matter workspaces` in the practice-level CLAUDE.md. These rules belong to vendor-ai-review, a skill in the ai-governance-legal plugin of Anthropic's claude-for-legal repository.